`codeSessionRetentionIncludeSshAndWsl` is a Claude Desktop setting for third-party (3P) deployments, added in v18.19841.1 (2026-12-01) and off by default. When it is on, the app deletes idle SSH and WSL sessions from the computer 7 days past the retention period that `codeSessionRetentionDays` sets, or usually 37 days if work waits or may still run. The deletion has no undo, and the setting can end Claude Code on SSH hosts.